Omar, a freelance developer, wants his working notes archived when a Claude Code session ends. The script takes about ten seconds, and it doesn't get to finish.

His script runs as a `SessionEnd` hook, and that event has its own time limit. `SessionEnd` hooks of any type share a budget of 1.5 seconds, so all of them draw on the same short allowance. If settings give a hook a longer `timeout`, in seconds, Claude Code raises the budget to match, up to 60 seconds.

```json
{
  "hooks": {
    "SessionEnd": [
      {
        "hooks": [
          {
            "type": "command",
            "command": "\"$CLAUDE_PROJECT_DIR\"/.claude/hooks/archive-notes.sh",
            "timeout": 20
          }
        ]
      }
    ]
  }
}
```

Here the budget becomes 20 seconds. A `timeout` above 60 would not extend it past 60 seconds.